A `BetaOrganization` object is what the Claude API sends back when a client requests information about the organization associated with its API key. The `Beta` prefix in the type name matches the place where the call is documented, the beta part of the API reference. The endpoint that returns this object is `GET /v1/organizations/me`, titled Get Current Organization.